Before her team starts using a command that converts slide templates into skills, an operations lead at a wealth management firm wants to know what it takes as input and which tools it may use. Both answers are in the front matter of the ppt-template command, part of the financial-analysis plugin in Anthropic's repository anthropics/financial-services:

```yaml
argument-hint: "[path to .pptx or .potx file]"
allowed-tools: ["Read", "Write", "Bash", "Glob"]
```

The argument is a path to a PowerPoint file, in either .pptx or .potx format. The allowed tools are four: Read, Write, Bash and Glob. She can tell her colleagues to have the location of their template file ready when they run the command, and she can record those four tools as the ones the command lists.